A data engineer named Tomás kept squinting at a long branch name in his Claude Desktop window and retyping it in his terminal, usually with a typo. He was doing this because opening his cloud session in the Claude Code CLI had failed with "Branch doesn't exist yet."

Retyping isn't needed. In the Code tab of Claude Desktop, click the branch name in the session and select **Copy branch name**. Then fetch that branch on the local machine, pasting the copied name in place of `<branch-name>`:

```bash
git fetch origin <branch-name>
git checkout <branch-name>
```

This addresses the message because cloud sessions can create branches that aren't yet present on your computer. Copying gives Tomás the exact name, and fetching brings the branch into his local repository.